# How to use Okta for Claude Desktop single sign-on to an LLM gateway

With single sign-on, each Claude Desktop user signs in with a work account, and the app sends a per-user token to your LLM gateway on every request. With Okta, setup happens in three places.

**1. Okta Admin Console.** Create a **Native** application with two grant types: **Authorization Code** and **Refresh Token**. Okta matches the redirect URI exactly, port included, so choose a fixed port such as `53180` and register `http://127.0.0.1:53180/callback`. If you add the second redirect URI for Claude Code in the terminal, give it the same port.

**2. The gateway.** Its JWT validation needs three values:

- JWKS URL: `https://YOUR_ORG.okta.com/oauth2/v1/keys`, or, for a custom authorization server, the `jwks_uri` value in that server's metadata document
- Audience: the Okta client ID
- Issuer: the **Issuer URL** that you enter in the app

In LiteLLM, where this setup requires a LiteLLM Enterprise license, a database and a master key, the settings look like this:

```yaml
environment_variables:
  JWT_PUBLIC_KEY_URL: https://YOUR_ORG.okta.com/oauth2/v1/keys
  JWT_AUDIENCE: YOUR_CLIENT_ID
  JWT_ISSUER: https://YOUR_ORG.okta.com

general_settings:
  enable_jwt_auth: true
  litellm_jwtauth:
    user_id_jwt_field: sub
    enforce_rbac: true
```

LiteLLM rejects users who have no user record, so create records keyed on `sub` or have LiteLLM create them at first sign-in.

**3. Claude Desktop.** Open **Developer > Configure Third-Party Inference…**, set **Inference provider** to **Gateway** and **Credential kind** to **Interactive sign-in**, and enter the **Gateway base URL**. Under **Gateway SSO IdP (OIDC)**, enter the Okta client ID, put the registered port in **Redirect port**, and set **Issuer URL** to `https://YOUR_ORG.okta.com`. A custom authorization server uses `https://YOUR_ORG.okta.com/oauth2/AUTH_SERVER_ID`.

Don't paste the **Metadata URI**, which ends in `/.well-known/openid-configuration`, into **Issuer URL**. When in doubt, open that URI in a browser and copy the `"issuer"` field from the JSON.